Objects on a Claude Slides slide are nested: the slide holds objects, and a group holds objects of its own. Tabbing through the editor therefore stops on the slide only once. To reach what's on it, press Return on Mac or Enter on Windows, and use the same key to enter a group. From there Tab and Shift+Tab step through objects without leaving the slide, and Home or End jumps to either end. Climbing one level out of a group takes Shift+Return (Shift+Enter on Windows), and getting back out to the slide itself takes Escape.